Setting up workflow runs in Claude Managed Agents includes sending a beta header, because the feature that produces those runs is in beta. A workflow run is one execution of a workflow, a program that an agent writes to run many agents and combine what they return. The feature is called dynamic workflows, and one beta header is required for it:

```
managed-agents-2026-04-01
```